`geo` is an optional body parameter of the Claude API endpoint `POST /v1/organizations/external_keys`, which creates an external key config for an organization. It sets the data residency geo, and that geo selects the region the key is used in. The sole supported value is `us`.

```json
{
  "provider_config": {
    "kms_arn": "arn:aws:kms:us-east-1:111122223333:key/abcd1234-5678-90ab-cdef-000011112222",
    "type": "aws"
  },
  "geo": "us"
}
```